Twilio Skills, which ship inside the Twilio plugin for Claude Code and give AI coding agents procedural knowledge, have a stated scope. The plugin's Claude marketplace listing says they cover SMS, Voice, WhatsApp, Verify, SendGrid and Compliance, and it adds "30+ products" to that list of named areas.